"Could it pay a supplier out of my account?" asks Elena, who runs a neighbourhood bakery and is thinking of letting Claude help with her books. For the SuperBooks connector, the listing in the Claude marketplace answers directly: "The connector never moves money". The reason given is that bank connections, payments and billing exist only in the SuperBooks app, so Elena handles those there herself. One action through the connector does reach the outside world: sending an invoice emails it to her customer. According to the listing, nothing else leaves her account. She can have Claude inspect transactions or find unpaid invoices, while linking a bank or making a payment stays in the app.